Microsoft Foundry has a single API entry for Claude's MCP connector: the Messages API, in beta, with all models. Managed Agents is not listed for the connector on this platform. The MCP connector is the feature that connects a request to remote Model Context Protocol (MCP) servers without a separate MCP client. Requests on Foundry need a beta header, and the two listed values are `mcp-client-2026-11-21` and `mcp-client-2025-11-20`.